Choosing how to get Zoom recordings and transcripts depends on the kind of system being built, according to the Recording & Transcription guide in the partner-built Zoom plugin for Claude. A deterministic archival pipeline should rely primarily on the REST API together with webhooks. An AI agent that finds its tools through discovery and needs meeting summaries or transcripts is pointed elsewhere: the guide tells it to use `zoom-mcp`.